**A support bot that should sometimes skip its tools and sometimes must use one**

Consider a bot built on the Claude Messages API with an order lookup tool and a refund tool. For small talk it wants no tool calls, for an order question it wants the lookup specifically, and elsewhere Claude can judge. One parameter, `tool_choice`, expresses each case: `none` blocks calls, `tool` forces the named tool, and `auto`, the default, leaves the decision to Claude. A fourth type, `any`, forces a call to whichever provided tool. Expect a 400 error from `tool` or `any` on models without forced calls, such as Claude Fable 5.2, and note that manual extended thinking makes forcing impossible.